**Translating snake_case examples into C#**

*Every Claude Managed Agents sample I find says `configs` and `permission_policy`. I write C#, and a coworker uses PHP. What are these called for us?*

The spelling depends on the SDK. These are the names for configuring the built-in toolset, `agent_toolset_20260401`:

| JSON field | C# and Go | Java and PHP |
| --- | --- | --- |
| `configs` | `Configs` | |
| `name` | `Name` | |
| `type` | `Type` | |
| `permission_policy` | `PermissionPolicy` | `permissionPolicy` |

In C# you fill `Configs` with entries identified by `Name`, optionally adding `Type` with the same value, and Go follows the same capitalization. Your PHP coworker writes the policy field as `permissionPolicy`, as Java developers do. That policy controls whether a tool's calls run unconfirmed, need confirmation, or go to the server for evaluation. Claude Managed Agents is in beta.